**The system prompt as a boundary between execution environments**

The system prompt is where a Claude API application tells Claude that the code execution tool (Anthropic's sandbox) and client-side execution tools, such as a Bash tool, are separate. Two instructions carry this: state does not cross between environments, and any result needed elsewhere must be written into the later tool call.

```text
When multiple code execution environments are available, be aware that:
- Variables, files, and state do NOT persist between different execution environments
- If you need to pass results between environments, explicitly include outputs in subsequent tool calls rather than assuming shared state
```